Participants are told at the outset that they are speaking with an AI, and they are told in two places: at the start of the invitation and at the start of the interview. The host has no way to take this fixed notice out. The rule applies to all invitations and interviews from Tracy AI Interviewer, the plugin that Qode lists in the Claude marketplace.